**Q: Server example for returning a supersession key from an MCP App tool? TypeScript please.**

Register the tool with `registerAppTool` from `@modelcontextprotocol/ext-apps/server`, and return the key in `structuredContent` alongside the normal tool output. The key is the `seq` and `createdAt` pair that lets widget copies in a Claude conversation work out which is newest. This `show_cart` tool uses a per-process counter, which suits a demo; production servers should derive the key from something durable.

```ts
import { registerAppTool } from "@modelcontextprotocol/ext-apps/server";
import { z } from "zod";

let callSeq = 0;

registerAppTool(
  server,
  "show_cart",
  {
    title: "Show cart",
    description: "Render the user's shopping cart as an interactive widget.",
    inputSchema: { items: z.array(z.string()).optional() },
    _meta: { ui: { resourceUri: "ui://cart-demo/cart.html" } },
  },
  async ({ items }) => {
    const list = items ?? [];
    const seq = ++callSeq;
    const createdAt = Date.now();
    return {
      content: [{ type: "text", text: `Cart rendered with ${list.length} item(s).` }],
      structuredContent: { items: list, seq, createdAt },
    };
  },
);
```